When a Claude Code API request fails because of a connection failure, the OpenTelemetry failure record has no HTTP status code, because the attribute is left out for non-HTTP errors. A query that groups failures by status therefore needs to handle records where the value is missing. That numeric attribute is `status_code` on the `claude_code.api_error` event. To learn how many tries were made, counting the initial request along with any later ones, read `attempt` on the same event.